**Why is my count 2 after mounting the pane twice?**

*My Claude Code mod test mounts a counter pane for `terminal`, presses the button, unmounts, then repeats for `desktop`. I expected each mount to start fresh and save 1. The saved count is 2. Bug?*

That is expected behavior. All the `$.ui.mount` calls within one test draw through the same loaded module, so state carries from one mount to the next. The terminal press brings the count to 1, and the desktop press continues from there.

```typescript
for (const surface of ['terminal', 'desktop'] as const) {
  const ui = await $.ui.mount({ ...PANE, surface })
  await ui.press({ key: 'tab-two' })
  await ui.press({ key: 'more' })
  await ui.unmount()
}
expect(saved.get('count')).toBe(2)
```

Here `PANE` is the pane's mount arguments and `saved` is a Map stubbing `$.store`.